A controls technician isn't sure what timezone the plant's historian uses and suggests copying whatever the system's default setting shows. The `onboarding` skill in the Claude for Manufacturing plugin tells Claude not to do that. According to its `time-config.md` file, a default setting reflects the zone the account was created in, which is not necessarily where the data was recorded, so no zone should be inferred from it. When asking about a data source's timezone, Claude is instructed to offer the plant's local zone as the likely answer without assuming it. The reason is that historians and cloud systems are frequently UTC, so the technician's historian may well not be on local time.